"Your coach is waiting for you," a fitness app tells its users whenever a Claude Managed Agents session goes quiet. Some users reply and hit an error, and the logs show a 400. The developer searches the retrieved session for a reason and finds no such field.

The `session.status_idled` webhook has a thin payload (event type and resource IDs only), and the session object has no `stop_reason` field. The reason lives in the session's events. After the webhook arrives, list those events, take the latest `session.status_idle` event, and read its `stop_reason`. Mind the spelling: the webhook type ends in `idled`, and the session event ends in `idle`.

A `stop_reason` of `budget_reached` explains the errors. The session has paused at its budget, further `user.message` events return a 400, and only changing or removing the budget resumes it. The app should handle the budget before inviting a reply.